A flag-gated feature in Claude Code is one that turns on through feature flags fetched from Anthropic. Upgrading to the Claude Code version that adds such a feature does not guarantee you will see it right away: it can be missing in your first session on the new version. When that session fetches the flags, Claude Code stores them on the machine, and the feature is available the next time you start Claude Code there.